**Can I share one Anthropic Ruby client between threads and forked workers?**

*My Ruby app calls the Claude API from several threads, and it also forks worker processes. Is one `Anthropic::Client` OK for all of that?*

Threads are fine: `Anthropic::Client` instances in the Anthropic Ruby SDK are threadsafe. Forking carries a condition. A client is fork-safe only when it has no in-flight HTTP requests, meaning no request is still underway at the moment you fork. Arrange your forks for a point when the client is idle.

The thread guarantee belongs to the client class. Unless otherwise specified, the SDK's other classes have no locks protecting their underlying data structures, so don't assume that they are protected in the same way when several threads touch them.